**How to request zero data retention for Claude**

Zero data retention (ZDR) keeps customer prompts and Claude's responses from being stored at rest after the API response is returned, except where needed to comply with law or combat misuse. It is arranged by request, and the route depends on the platform.

1. **Identify where your requests go.** The first-party Claude API and Claude Platform on AWS share one data retention policy, but they have different contacts for ZDR.
2. **On the Claude API, write to sales.** The Anthropic sales team takes ZDR requests at claude.com/contact-sales.
3. **On Claude Platform on AWS, go to your account representative.** ZDR is available there on request, and your Anthropic account representative is the person to ask to have it enabled. HIPAA readiness, the arrangement for organizations that handle protected health information, is also offered on Claude Platform on AWS and has its own requirements for that platform.
4. **List every organization that needs coverage.** ZDR is turned on one organization at a time. An organization created later under the same account does not inherit it, so your Anthropic account team has to enable it separately for each new one.
5. **Check the products your people use.** Some products fall outside ZDR. Claude for Excel is one: it is not currently ZDR-eligible.

To confirm afterward that an organization has Legacy ZDR (the arrangement distinct from Enterprise Frontier Safeguards ZDR, which is in beta), check your contract terms or ask your Anthropic account representative.